The `web_search` and `web_fetch` entries in the agent toolset's `configs` array hold web tool settings for Claude Managed Agents (beta). They are set once rather than on every request. C# and Go name the array `Configs`, and field spelling depends on the SDK language:

| Base name | Java, PHP | C#, Go |
| --- | --- | --- |
| `allowed_domains` | `allowedDomains` | `AllowedDomains` |
| `blocked_domains` | `blockedDomains` | `BlockedDomains` |
| `max_content_tokens` | `maxContentTokens` | `MaxContentTokens` |
| `user_location` | `userLocation` | `UserLocation` |